A large Agent Skill served over the Model Context Protocol (MCP) does not force a host to pay for all of its files, because the host fetches a file only when it needs it. What a session spends in round trips follows the number of files it really uses, at one trip each. Symlinks and executable bits, however, cannot be conveyed at all. These trade-offs result from leaving archives out of the Skills Extension, SEP-2640, which was created 2026-04-23.